Threatening a lawsuit over an unregistered US copyright may mean threatening something the sender cannot yet file. Registration is required for claims filed in US suits, and statutory damages and fees depend on registration that came before the infringement, according to the ip-legal plugin in Anthropic's claude-for-legal repository. So that the point is checked before a letter mentions litigation, the plugin's `cease-desist` skill marks any unregistered copyright with an `[SME VERIFY]` warning in Step 1 of send mode.